A developer at a translation service opens the Claude Console to connect a publishing client's bucket. She expects an option that reserves the bucket for that one client, but the dialog box doesn't show it. She is tempted to continue and fix the ownership afterward.

In the **Connect storage** dialog box for Enterprise Frontier Safeguards (EFS, in beta), the option is the checkbox **Use this storage destination exclusively for one of your customers**. If it doesn't appear, she should cancel and register the bucket with the Admin API. Continuing would connect the bucket without the publisher's user profile, which can't be added later, and other customers' data could end up in the bucket. The Admin API route is `POST /v1/organizations/external_storage`, with `user_profile_id` set to the publisher's user profile ID.